Some Claude models require 30-day data retention, and sending protected health information (PHI) to one of them takes extra setup first. Raise it with your Anthropic account team, and hold back all PHI until they tell you that the setup is ready. What you are asking them about is a separate HIPAA-ready organization.